**All Claude models share one compaction summary prompt, right? I'm planning to switch models mid-project.**

They don't. In the Claude Messages API's threshold compaction (the beta `compact_20260112` edit, header `compact-2026-01-12`), the default summarization prompt differs from model to model, so a switch can change the wording Claude receives.

What the defaults have in common is their goal and format. Every one directs Claude to put a summary inside `<summary></summary>` tags, holding the information needed to carry on with the task in a future context window. As an illustration, one default explains that the raw history may no longer be accessible and asks Claude to write down "anything that would be helpful, including the state, next steps, learnings etc."